You don't have to write a system prompt telling Claude to check its saved notes first, log progress along the way, or expect a sudden context window reset. The Claude API supplies all three instructions itself once the request's `tools` list includes the memory tool:

```python
tools=[{"type": "memory_20250818", "name": "memory"}]
```

The added text opens with "IMPORTANT: ALWAYS VIEW YOUR MEMORY DIRECTORY BEFORE DOING ANYTHING ELSE." and continues under the label "MEMORY PROTOCOL", whose first step is a `view` call to look for earlier progress.